How can you tell whether a stored agent has changed since it was made? In the Claude Managed Agents beta, a counter on the agent begins at 1 and rises whenever an update alters the configuration, so a value above 1 signals a change. That counter is the `version` field. The API supplies it at creation, alongside timestamps, the marker `"type": "agent"` and an identifier in `id` such as `agent_01HqR2k7vXbZ9mNpL3wYcT8f`.